To build one PDF from pages 1-3 of one file, 5-7 of a second and 2 and 4 of a third, the REFERENCE.md of the pdf skill in anthropics/skills lists each file with its range after `qpdf --empty --pages`. Pulling a mixed selection of single pages and ranges out of just one document uses the same `--pages` option, with the input file named and a list such as `1,3-5,8,10-end`.

```bash
# Merge specific pages from multiple PDFs
qpdf --empty --pages doc1.pdf 1-3 doc2.pdf 5-7 doc3.pdf 2,4 -- combined.pdf
# Extract specific pages with complex ranges
qpdf input.pdf --pages input.pdf 1,3-5,8,10-end -- extracted.pdf
```